Exporting data by hand once a week is less clever than automating a vendor's screens, but it keeps working after the vendor redesigns its interface, whereas the automation stops with no warning beyond the data drying up. Steering the owner toward the manual route is usually correct, and business owners respect hearing this plainly. That judgment belongs to the build-connector skill, which ships in Anthropic's Small Business plugin in the anthropics/knowledge-work-plugins repository.